Witness posture is the classification made in Step 1a of the `deposition-prep` skill, which belongs to the litigation-legal plugin in Anthropic's claude-for-legal repository. The skill lists four postures: adverse or hostile, friendly or your own, neutral third-party, and corporate representative (30(b)(6) or state equivalent). Claude is told to identify the posture before writing a single question, because the question form, the approach to documents and the use of impeachment material all depend on it.